Choosing between the two remedies for a failed P-384 handshake is simpler with a future Claude API requirement in mind. A client can either enable the P-384 curve (`secp384r1`) or enable a specific protocol version. The protocol option is the recommended one, and it is also the version that the Claude API is going to make mandatory later. That version is TLS 1.3. P-384 support is relevant because Claude's hosts, including `api.anthropic.com`, are switching to certificates with P-384 keys. Neither fix calls for disabling existing versions or curves, which can break connections.